Archiving a workspace through the Admin API becomes a sensitive action (a request meant for a short-lived `org:admin` access token) if that workspace has External Storage attached. Under `/v1/organizations`, the request is `POST /workspaces/{workspace_id}/archive`. In a Claude Console organization, the requests that create, change or activate External Storage are sensitive as well: `POST /external_storage`, `POST /external_storage/{external_storage_id}` and `POST /external_storage/{external_storage_id}/activate`, all beneath the same prefix.